Priyanka manages devices for a logistics company whose developers use Code sessions in Claude Desktop. They complain about constant approval pop-ups for terminal commands that are already confined, and she wants one central change rather than helping each person.

She can set `sandbox.autoAllowBashIfSandboxed` to `true` in Claude Code managed settings. The setting is off by default, which is why many sandboxed commands ask first in **Manual** and **Accept edits** modes. Once it's `true`, most sandboxed commands run without asking.

One check comes before the rollout. Claude Desktop supplies its own sandbox, a network one from `allowedEgressHosts` and a filesystem one from `allowedWorkspaceFolders`, and Claude Code managed settings can replace that sandbox along with other policy values from Claude Desktop. Priyanka should first review how Claude Code's managed settings interact with Claude Desktop's configuration, and only then deploy the setting.